To hear directly from members about the value they get from Claude, a Team or Enterprise organization can put brief questions in front of them while they use the product. Each question arrives as a small card in chat or in Cowork, and the organization reviews the responses in aggregate. The feature that does this is called Surveys, and it is reached by going to Analytics > Surveys.